**We set up a second Anthropic organization and pointed it at the Cloud Storage bucket our first one already uses. Why won't it activate?**

For customer-owned storage in Enterprise Frontier Safeguards (beta), **Test setup** or the Admin API activate request fails when another organization has used the bucket. Delete the storage destination (Anthropic's record of the bucket, called an External Storage in the API), then redo the Google Cloud bucket setup with a new bucket name and a new empty folder. The bucket, key, and roles from the first apply stay where they are.

Follow the same steps if the bucket name you chose is already taken. There, the first apply's key and roles stay in your project.